When `fallback_has_prefill_claim` is `true` in a refusal's `stop_details`, the partial answer can be finished by another model. This is part of fallback credit, the Claude Messages API beta `fallback-credit-2026-07-01`. Append the refused `content` to `messages` as a single assistant message and send the token with it. In Python, where `blocks` is that content without unanswered tool calls or trailing whitespace:

```python
if details.fallback_has_prefill_claim:
    messages = [*messages, {"role": "assistant", "content": blocks}]
```

The fallback model, for example `claude-opus-4-8`, resumes at that point, and server tools that already ran are not repeated.